**Q: My guess is that Reversia went with Claude because it was the cheapest option. True?**

It wasn't the cheapest, by the company's own account. Anatole Rozan, co-founder of the Shopify translation platform Reversia, said of Claude in Anthropic's case study: "It's overall more expensive than some alternatives, but we haven't found anything better to this day."

His reasoning was about what Reversia sells: "For a product where translation quality is the entire value proposition, that's what matters." The choice followed Reversia's own side-by-side benchmark of multiple providers on real merchant content, in which Claude scored highest on all four quality metrics. Reversia's primary translation model at the time of the case study was Claude Sonnet 4.6.